Two analysts on a hospital group's security team say they are overloaded, while a third seems to have room for more. Before handing out next week's work, the team lead wants to see who holds which threats and how the load is spread.

Since the team keeps its threats in a Defense.com portal, the lead can use the Defense.com Threat Analysis plugin for Claude. The plugin connects Claude to the portal and lets users view team workload and assignments. Among its tools are `get_workload_analysis`, which matches the question about the team's load, and `get_threats_by_assignee`, which matches the question of who holds what. An assignee is the person to whom a threat has been assigned. With the plugin added to Claude and connected to the portal, the lead can ask about workload and about each analyst's assignments.